Hannah handles IT for sixty developers and has drafted a script that edits each person's shell profile to switch on usage reporting in Claude Code. The company already runs a Claude apps gateway, which can do this for her.

Telemetry is off in the Claude Code CLI by default. When `gateway.yaml` sets both `telemetry.forward_to` (the collectors to relay to) and `listen.public_url`, the gateway turns telemetry on for connected clients by pushing six environment variables through `/managed/settings`:

* `CLAUDE_CODE_ENABLE_TELEMETRY=1`
* `OTEL_METRICS_EXPORTER`, `OTEL_LOGS_EXPORTER`, and `OTEL_TRACES_EXPORTER`, each `otlp` if at least one destination enables that signal and `none` otherwise
* `OTEL_EXPORTER_OTLP_ENDPOINT=<public_url>`
* `OTEL_EXPORTER_OTLP_PROTOCOL=http/protobuf`

If Hannah adds her own labels with `telemetry.resource_attributes`, the gateway also pushes `OTEL_RESOURCE_ATTRIBUTES`. Traces additionally need `CLAUDE_CODE_ENHANCED_TELEMETRY_BETA=1` on each client, which the gateway doesn't push.